# Comparing the Three Trend Categories in the 2026 Agentic Coding Trends Report

Anthropic's 2026 Agentic Coding Trends Report divides its predictions about AI coding agents into three categories, each concerned with a different subject.

| Category | Subject | What the report says of these trends |
|---|---|---|
| Foundation trends | Development work | Anthropic believes they will reshape how that work happens |
| Capability trends | The agents themselves | They look to expand what agents can accomplish |
| Impact trends | The business and the organization | Anthropic anticipates they will affect business outcomes and organizational structures |

The first category is about the way software gets built, the second is about the reach of the agents, and the third is about results and structure at the level of the organization.

Eight trends are distributed among these three groups. Anthropic, which published the guide on claude.com, predicts that together they will define agentic coding in 2026, and it credits its own experiences working with customers as the inspiration for them.

Separately from the predictions, the report says what AI can already do. According to Anthropic, engineering teams found that AI can now handle whole implementation workflows. The work named under that heading covers writing tests, debugging failures, producing documentation and finding a way through codebases that are increasingly complex. The report presents this as a discovery that teams have already made, whereas the foundation, capability and impact trends describe what Anthropic expects in 2026.